**The template pattern for Agent Skills**

The template pattern is a common authoring pattern for Agent Skills on Claude Platform. The Skill includes a template showing the format that Claude's output should take. How strictly the template applies is the author's choice and should match the need. A strict version fits requirements such as API responses or data formats, and a flexible version fits cases where adaptation is useful.